To save time, a developer on a veterinary clinic's supply-ordering tool wrote instructions telling Claude to look in `../` for order templates and to move files around with shell commands. A teammate asks how seriously to take those shortcuts.

When vetting an Agent Skill, the directory of instructions and resources given to Claude, both shortcuts are Medium concerns in the enterprise risk tier assessment.

**Filesystem access scope** covers paths outside the Skill directory, broad glob patterns and path traversal (`../`). The worry is that the Skill might access unintended data.

**Tool calls** covers instructions directing Claude to use bash, file operations or other tools. These call for a review of what operations are performed.

The teammate's job is to list every bash command, file operation and tool reference in the Skill, and to consider the combined risk if file-read and network tools appear together.